Claude Code hooks, custom shell commands that run automatically on session events, solve three categories of problems according to Anthropic's December 11, 2025 article on configuring them. First, they eliminate repetitive manual steps, such as running a formatter after each file change or approving `npm test` yet again. Second, they enforce project-specific rules automatically, with guardrails that run every time and not only when someone remembers to check. Third, they inject dynamic context without manual effort.